**`ANTHROPIC_BEDROCK_REGION_PREFIX`**

`ANTHROPIC_BEDROCK_REGION_PREFIX` is an environment variable for using Claude Code with Amazon Bedrock, added in Claude Code 2.1.224. Setting it makes Claude Code prefer a specific cross-region inference profile over the profile derived from `AWS_REGION`. One value appears in the later 2.1.354 release notes, where `global` moves all models to global profiles:

```bash
ANTHROPIC_BEDROCK_REGION_PREFIX=global
```